Changing one limiter on a Claude workspace doesn't require resending the others, since types that a request leaves unnamed keep the values they have. In the Rate Limits API, part of the Admin API, the update `POST` for a workspace's rate limit group lists only the intended changes as `{type, value}` objects in a `limits` array. At least one object is needed, and no limiter type may appear twice. To adjust only requests per minute, send:

```json
{
  "limits": [
    { "type": "requests_per_minute", "value": 2000 }
  ]
}
```